**Removing a published artifact for good**

If a page that Claude Code published to claude.ai should no longer exist, you can delete it permanently, provided that you own it and aren't working in a cloud session. Claude Code asks you to confirm first. Once the page, called an artifact, is deleted, nobody can open its link anymore, not even you. To do this, run `/artifacts`, select the entry, and press `d`.